# Review Notes: A Draft Rollout Memo for Claude for PowerPoint

An IT colleague drafted a memo introducing the Claude for PowerPoint add-in to an Enterprise organization. Four statements need correction.

> "Every employee must have a Claude account, whatever route our AI traffic takes."

This is too broad. Where an organization routes AI traffic through Amazon Bedrock, Google Cloud Vertex AI, Microsoft Foundry, or an LLM gateway, the admin can deploy the add-in without individual Claude accounts.

> "The add-in follows our custom data retention settings."

Custom retention settings that an organization has set are not inherited by Claude for PowerPoint. Replace the line with the actual rule: inputs and outputs are deleted on the backend within 30 days of receipt or generation, except in the cases outlined in Anthropic's privacy article "How long do you store my organization's data?". Add that data is cached for a number of hours after deletion, which lets users access context in presentations they recently closed.

> "PowerPoint activity will show up in our Enterprise audit logs."

Activity in Claude for PowerPoint is not included in Enterprise audit logs. The draft seems to merge audit logs with the Compliance API, and the two are separate features.

> "Compliance API coverage needs extra setup and new keys."

Neither is needed. If an Enterprise organization has the Compliance API enabled, its Claude for PowerPoint sessions are included with no additional setup, and the same Compliance Access Keys apply. The memo should keep both conditions: an Enterprise organization, with the Compliance API enabled.